**Side by side: a budget on a session and a budget on a deployment**

The same `budget` object can be placed on two Claude Managed Agents (beta) resources: a session, or a deployment, which starts sessions. The shape is identical, with the amount written in US cents, so this one means $20:

```json
{
  "budget": {
    "type": "limit",
    "max_list_cost": { "amount": "2000", "currency": "USD" }
  }
}
```

The rules around the object differ. "List cost" below means consumption priced at public list rates.

| Question | Session | Deployment |
| --- | --- | --- |
| When can it be attached? | At creation only; adding one later returns a 400 | On create or update |
| What does it bound? | That session's list cost | Each started session separately, through a copy of the cap; cumulative spend is not bounded |
| What does a change affect? | That session; a value at or below its consumed list cost returns a 400 | Sessions started afterward, not ones already running |
| Can it return after clearing? | No; re-adding returns a 400 | Yes |

Clearing is done with `"budget": null`, which each client writes in its own way:

| Client | Form |
| --- | --- |
| Python | `budget=None` |
| TypeScript | `budget: null` |
| Ruby | `budget: nil` |
| Go | `Budget: param.NullStruct[anthropic.BetaManagedAgentsBudgetLimitParam]()` |
| Java | `.budget(Optional.empty())` |
| C# | `Budget = null` |
| PHP | `requestOptions: ['extraBodyParams' => ['budget' => null]]` |
| Rust | `.budget(Nullable::Null)` |
| CLI | `--budget null` |

Because both resources use the same syntax, check which one a call targets. Sent to a deployment, the null is reversible. Sent to a session, it removes the cap permanently.